Signing in, sending a message, and having Claude run a shell command are the three checks to perform on a pilot device before Claude Desktop is rolled out for Claude for Government on certain networks. The tests are called for when the agency's proxy inspects TLS. Sending the app's traffic through the network's proxy server is itself a supported setup in Claude Desktop.